One hour at the very most, 5 minutes as the planning assumption, and possibly less than 5 minutes: those figures describe how long the Claude Messages API keeps a conversation available for new-messages-only requests. The clock runs from the last response the API stored, and the API picks the duration anew each time it stores one, so a longer time seen once may not repeat. You have no way to choose the value yourself. These are the lifetime rules of a message thread, which is in beta.